Tier suggestions based on what a project's code does can be placed in that project's CLAUDE.md, as part of an Abo Fles override block. Abo Fles is a plugin in the Claude marketplace that selects model and effort per subagent, and according to its listing the command that adds this block is:

```
/init
```